Most of an agent definition can be left blank in the Claude Managed Agents beta. A persona, tools, third-party servers, domain context, delegation, a summary and tracking data are all optional, and they correspond to `system`, `tools`, `mcp_servers`, `skills`, `multiagent`, `description` and `metadata`. Two things must always be supplied out of the nine possible fields: a readable label and a Claude model, given as `name` and `model`.